**Q: I have to bill Claude API spend back to each internal team and hand finance a spreadsheet. Is the Usage and Cost API meant for that, and is there worked code somewhere?**

Both jobs are common uses of it. The legacy Usage and Cost API, supported for Claude Console organizations, fits chargebacks (allocating expenses by workspace) and CSV reports for finance teams. It also suits alerts on spending thresholds, daily tracking of token consumption trends, and measuring and optimizing prompt caching. Detailed implementations are in the Claude Cookbook at platform.claude.com/cookbook.

If this is a new integration, use the Usage and Cost Analytics API. It is in beta and reports usage and cost with more grouping and filtering dimensions.